Coaches using a youth-soccer analytics app want injury-risk models and trend charts. The developer's prompt opens with a list of packages for Claude to install first, and that step never succeeds.

Installation is impossible in the code execution tool's container: it has no internet access, so Claude can't download or add packages at runtime. Only the pre-installed Python libraries are available, including:

* **Data science:** pandas, numpy, scipy, scikit-learn, statsmodels
* **Charts:** matplotlib, seaborn
* **Math:** sympy, mpmath
* **Utilities:** tqdm, python-dateutil, pytz, joblib

The developer drops the install step and names libraries from this list, for example scikit-learn for the risk model and seaborn for the trend chart. Enabling the tool needs only its fixed definition in the request's tools:

```json
{
  "type": "code_execution_20250825",
  "name": "code_execution"
}
```